Connecting email, calendar and documents to Claude was one of two additions to the Claude apps that Anthropic made public on April 15, 2025. That connection came through a Google Workspace integration. Alongside it arrived a capability for in-depth searching, named Research. Both were introduced in a single post, which carried the title "Claude takes research to new places."